An inventory-forecasting vendor uses Claude Platform on AWS and has just opened workspaces in a third AWS region. Its month-end job still calls a hard-coded pair of endpoints, so the new workspaces never show up in the totals.

On Claude Platform on AWS, a request to the Usage and Cost Analytics API (beta) sees only the workspaces in the AWS region of the endpoint being called. Covering the whole organization means calling the endpoint of every region, so the job needs the third one added and its results combined with the others.

Both the usage endpoint and the cost endpoint are available there. Requests go to the Claude Platform on AWS base URL and use that platform's authentication; an Admin API key isn't used. AWS IAM decides whether they're allowed, through the `ListAccountUsage` and `ListAccountCost` actions.